A chief technology officer at a hedge fund is asked what must be in place before Claude can apply the senior analysts' methods across more names, and whether that work is lost when models change. Anthropic's guide "The AI investment firm" lists four things that a firm needs: connected data, methods written as skills, evals that score the agent's work, and a memory of past work. A skill is a set of instructions that Claude follows much like an employee would, and evals are scored tests built from a team's real work. On the second question, the guide says that all of it belongs to the firm and that teams refine it as they work. Each new model starts from everything the firm has built.